**Q: We've run entity calendars in spreadsheets for years. Before migrating to the claude-for-legal entity-compliance skill, I want to map columns. What does it record per filing?**

Eight fields, nested under each jurisdiction in the `compliance-tracker.yaml` file used by Anthropic's corporate-legal plugin:

```yaml
        filings:
          - type: "[Annual Report / Franchise Tax / Statement of Information / Biennial Statement / other]"
            due_date: "[YYYY-MM-DD]"
            due_basis: "[fixed date / anniversary month / other]"
            last_filed: "[date or null]"
            last_fee: "[amount or null]"
            status: "[current / due_soon / overdue / unknown]"
            confirmed_good_standing: "[date or null]"
            notes: ""
```

Your filing-type column maps to `type`, and deadlines go in `due_date` in YYYY-MM-DD form. `due_basis` explains how the deadline is set: a fixed date, an anniversary month, or something else. `last_filed`, `last_fee` and `confirmed_good_standing` can each be null. `status` takes one of four values, and `notes` holds free text.